To graph daily Claude usage for a wedding-planning app, a developer tried counting entries in the audit log of the company's encryption key, and the graph came out well below the app's own request counter. The log was never a request meter. With Enterprise Frontier Safeguards (EFS), in beta on Claude Platform, a customer-managed key's audit log shows calls from Anthropic once the key takes effect, but not one call per request. On a workspace that already serves traffic, taking effect can need up to a day after saving. What the log does answer is who is calling the key. Every call that isn't from the developer's own team should come from the identity named on the setup page for that key's service. A caller that fits neither group is a reason to contact the Anthropic account team.